A developer is writing the architecture notes for a garden-planning app. One line concerns the reusable planting instructions that he uploaded for Claude, and he wants to record accurately whether they are kept after a request finishes. He had assumed they vanish along with the run.

Those instructions are an Agent Skill, a package of instructions, metadata and optional resources that Claude uses automatically when relevant. Agent Skills is not covered by zero data retention (ZDR) arrangements, so having such an arrangement does not extend it to Skills.

Two kinds of data are retained according to Anthropic's standard data retention policy: Skill definitions and execution data. For his notes, that means both the planting Skill itself and the data from running it fall under the standard policy, and the feature is marked as not eligible for ZDR.